The Meeting SDK iOS 5-Minute Preflight Runbook in the partner-built Zoom plugin for Claude lists the credentials that an integration must have. They are the Meeting SDK app credentials (Client ID and Secret), a Meeting SDK signature/JWT generated by the backend, and the meeting identifiers, namely `meetingNumber` and the password. A ZAK, the credential the runbook ties to host start flows, is also required when needed.